The Tasks extension of the Model Context Protocol (MCP) is identified as `io.modelcontextprotocol/tasks`. A server on revision `2026-07-28` advertises it in its `server/discover` result, placing the identifier in the `extensions` map inside `capabilities`. This example shows it next to the `tools` capability, with an empty settings object that indicates support with no additional settings:

```json
{
  "capabilities": {
    "tools": {},
    "extensions": {
      "io.modelcontextprotocol/tasks": {}
    }
  }
}
```